An `<entry>` element holds one knowledge base article in a retrieval-grounded prompt for Claude. Each entry has an `<id>`, a `<title>` and a `<content>` element, and all entries sit inside an enclosing `<kb>` block. An instruction after the block tells Claude to consult it first:

```text
<kb>
  <entry>
    <id>2</id>
    <title>Connect to VPN</title>
    <content>1. Install GlobalProtect from software center
2. Open GlobalProtect, enter "vpn.ourcompany.com"
3. Use AD credentials to log in</content>
  </entry>
</kb>

When helping users, always check the knowledge base first.
```